Whatever database dump utility came with the workstation is what a ticket-resale marketplace's engineer intends to use before updating the cluster that hosts its listing-review agent. A backup file would appear, but would it restore?

Upgrading self-hosted Claude Managed Agents on Kubernetes calls for `pg_dump` on the machine that runs the upgrade, and its major version has to match the database server's, which is 16 or later. With mismatched versions a restore can fail, and a restore may be the only route back after the upgrade's irreversible schema migration.

The engineer compares the two major versions, installs the matching client, and confirms ahead of time that `pg_dump` can connect to the database. For that connection test, a default install keeps the database password in the Kubernetes Secret named `cma-server-db`.